**Separating the token endpoint from your APIs**

The token endpoint of an authorization server connected to Claude Tag has to be set apart from the APIs that Claude will call with the access token it returns. One of two conditions must hold. Either the endpoint is on a different host from those APIs, for example `auth.example.com` and `api.example.com`, or its address has a folder of its own, like `/oauth2` in `https://auth.example.com/oauth2/token`.